A developer whose Zoom App integration is failing can rule out the common causes quickly before starting deep debugging. The partner-built Zoom plugin for Claude, kept in the anthropics/knowledge-work-plugins repository, supplies a checklist for this purpose inside its `zoom-apps-sdk` skill. The agent-skill standard makes `SKILL.md` the entrypoint of a skill, and the checklist is a recommended operational convention, which skills are not required to include. Its file is `RUNBOOK.md`, titled "Zoom Apps SDK 5-Minute Preflight Runbook".